# How to remove Claude's advisor tool mid-conversation without a 400 error

The advisor tool (beta) in the Claude API lets an executor model, which runs the agent loop, consult a higher-intelligence advisor model. Anthropic's May 13, 2026 guide to computer and browser use explains how to turn it off safely partway through a conversation.

**Know what a consult leaves behind.** Each time the tool fires, the executor emits a `server_tool_use` block with `name: "advisor"`, and an `advisor_tool_result` block follows it in the returned content. Both remain in the `messages` array with the rest of the history.

**Recognize the failure.** A harness may drop the advisor from its `tools` array after hitting a conversation-wide cap, changing config, or switching models. The earlier blocks are then orphaned: they refer to a tool that is no longer declared, so the API returns a 400 on the next request.

**Add a pre-send pass.** Whenever the advisor is disabled for a turn, walk the message history and strip both block types. Anthropic's example function should be called before any request that doesn't include the advisor tool:

```python
def strip_orphaned_advisor_blocks(messages):
    """Remove advisor server_tool_use / tool_result blocks from history.
    Call this before any request that doesn't include the advisor tool."""
    for msg in messages:
        content = msg.get("content")
        if not isinstance(content, list):
            continue
        msg["content"] = [
            block for block in content
            if not (
                isinstance(block, dict)
                and (
                    (block.get("type") == "server_tool_use"
                     and block.get("name") == "advisor")
                    or block.get("type") == "advisor_tool_result"
                )
            )
        ]
    return messages
```

The name check means that only `server_tool_use` blocks belonging to the advisor are removed, and messages whose content is not a list are skipped.